Writing a runbook for a dental-supply wholesaler, a developer wants to tell colleagues where the prompt-vetting server gets connected to Claude. She scans the claude.ai settings nav twice and finds no matching item.

There isn't one. The feature is Inference hooks, which lets a Claude Enterprise organization have its own AI security server allow or deny prompts and tool calls before Claude processes them. Its settings page sits beneath another page. The runbook, written for an Owner or Primary owner, should read:

1. Open **Data and privacy** under **Organization settings**.
2. In the **Inference hooks** section, turn on **Allow for your organization**, which unlocks the settings page.
3. Open the **Inference hooks** section to reach that page.

A breadcrumb reading **Data and privacy / Inference hooks** confirms that the reader has arrived at the right place.